**Context editing or compaction: choosing between them**

An agent on the Claude API that runs for many turns builds up a long transcript. Context editing and compaction both address that growth, and they treat old content differently.

Context editing prunes. It clears stale tool results and thinking blocks, and nothing is put in their place. Choose it when earlier tool outputs have stopped being relevant and the goal is a lean transcript that keeps the structure of the conversation. A search agent whose early results were already acted on is a typical fit.

Compaction summarizes. Where context editing deletes, compaction replaces earlier content with a summary.

The identifiers are easy to mix up, so keep them apart:

| Feature | Beta | Type |
|---|---|---|
| Context editing | `context-management-2025-06-27` | `clear_tool_uses_20250919` or `clear_thinking_20251015` |
| Compaction | `compact-2026-01-12` | `compact_20260112` |

Neither clearing strategy is a form of compaction, and `compact_20260112` is not a third context editing strategy. It belongs to a separate feature with its own beta.

After settling on context editing, pick the strategy by what has gone stale. Old tool results call for `clear_tool_uses_20250919`, and its optional `clear_tool_inputs: true` also removes the parameters of the matching `tool_use` calls. Thinking blocks call for `clear_thinking_20251015`. The strategy is listed in `context_management.edits`, and because context editing is in beta, the request goes through `client.beta.messages.*`.